**Vault types in the Rust crate: I'm guessing names and the compiler keeps rejecting them**

*Claude Managed Agents, `anthropic` crate. I want to call `client.beta().vaults()` but can't tell where its structs are.*

Stop guessing and follow the resource name. Every Managed Agents beta method takes types from the module that matches its resource under `anthropic::types::beta`, so vault types are in `anthropic::types::beta::vaults`. The same mapping covers the rest: `anthropic::types::beta::environments` holds environment params such as `EnvironmentCreateParams`, and `anthropic::types::beta::agents` holds agent params like `AgentCreateParams` along with toolset types like `BetaManagedAgentsAgentToolset20260401Params`. For the exact spelling of a binding, open the crate's `api.md` or read the crate's source; those two are the references to check.